The breakdown-diagnosis skill is part of the Claude for Manufacturing plugin and is used when a machine goes down. Its inputs include the sensor window before the failure, meaning the sensor data from the period leading up to it. The skill also reads the asset's maintenance history, including the free-text close-out notes that technicians wrote, and photos of what the technicians can see.